# How to Start and End a Session with the Zoom Video SDK for Web

These steps follow the Zoom Video SDK for Web API reference in the partner-built Zoom plugin for Claude.

1. **Test the browser.** `ZoomVideo.checkSystemRequirements()` returns a `MediaCompatibility` object whose booleans `audio`, `video` and `screen` report support for audio, video and screen sharing.
2. **Obtain the client.** `ZoomVideo.createClient()` gives back the singleton `VideoClient`, creating it when needed.
3. **Initialize.** Call `init(language, dependentAssets, options?)`. The optional third argument follows the `InitOptions` interface, in which `patchJsMedia` patches JS media and is recommended to be `true`. The remaining optional booleans are `webrtc` for WebRTC mode for HD, `enforceMultipleVideos` to force multi-video mode, and `stayAwake` to prevent screen sleep.
4. **Join.** `join(topic, token, userName, password?, timeout?)` requires the first three arguments.
5. **Fetch the media stream.** `getMediaStream()` returns the `Stream` for media operations. The reference warns that this call belongs after the join and never before it.
6. **Finish.** `leave(end?)` leaves or ends the session, and `ZoomVideo.destroyClient()` destroys the client and returns `Promise<void>`.

```typescript
const compat = ZoomVideo.checkSystemRequirements();
if (compat.audio && compat.video) {
  const client = ZoomVideo.createClient();
  await client.init(language, dependentAssets, { patchJsMedia: true });
  await client.join(topic, token, userName);
  const stream = client.getMediaStream(); // only after join
  // ...the session runs...
  await client.leave();
  await ZoomVideo.destroyClient();
}
```

The calls to `init`, `join` and `leave` each return an `ExecutedResult`. To react to events during the session, subscribe with `on(event, callback)` and remove the subscription with `off(event, callback)`. When logging the SDK version, read the string `ZoomVideo.VERSION`.